Late at night, the owner of a translation bureau in Lisbon wants to ask in Portuguese how to get Claude for her staff, and she has no wish to book a call. Her case matches the goals that Carl Johnson, a sales development leader at Anthropic, gave on September 30, 2026 for the company's buying agent, a Claude-powered chat built on Claude Managed Agents (beta). Johnson wrote that Anthropic wanted every customer to get a knowledgeable answer at any hour and in any language, and to buy however they preferred, which often means without talking to a sales rep. The second goal concerned the reps: they should spend their time on conversations where they can change the outcome. Previously, reps spent their days answering questions that the documentation already covered.